**Test plan: a Go parser for project and tag rows**

This plan covers Go code that reads Usage and Cost Analytics API reports by project and project tag, a beta feature that uses the header `analytics-usage-cost-2026-08-24`. The code under test is two helpers:

```go
noProject := row.ClaudeProjectID == ""
noTags := row.Tags == nil
```

Go marks the two absences differently: an empty string for `ClaudeProjectID` and `nil` for `Tags`. Python uses `None` for both, Ruby uses `nil` and Java uses `Optional.empty()`.

| Test | Fixture | Expected result |
| --- | --- | --- |
| 1 | The request doesn't group by project | `noProject` is true on all rows |
| 2 | The request doesn't group by any tag | `noTags` is true on all rows |
| 3 | The code looks up the tag key with a different spelling | No value is found on any row |
| 4 | Grouped by both, a row has no project ID | The row has no tag value either |
| 5 | Grouped by both, a row has a project ID and no tag value | The row is accepted as valid |

Tests 1 and 2 reflect how the API fills in fields: `claude_project_id` needs a group-by on that field, and `tags` needs a group-by on a tag. Test 3 exists because rows carry the tag key exactly as it is stored, and the lookup has to match that spelling.

Tests 4 and 5 are the two expected kinds of blank row, which grouping by both dimensions separates. When neither a missing group-by nor a spelling mismatch explains the blanks, these expected cases are the next place to look. Reports that include chat and session tags need their own tests, since a `null` `tags.claude_apps` value is diagnosed separately.